Halfway through a community board meeting on Zoom, the organizer hands control to the account that runs the group's Windows recording app. The volunteer who wrote the app wants it to try recording again after such a promotion. The local recording example for the Windows Meeting SDK in the Zoom plugin (anthropics/knowledge-work-plugins) has one handler for becoming host and one for becoming co-host.

```cpp
void onIsHost() {
    std::cout << "Now host - can start recording" << std::endl;
    attemptToStartRecording();
}

void onIsCoHost() {
    std::cout << "Now co-host - checking recording permission" << std::endl;
    attemptToStartRecording();
}
```

Both handlers call `attemptToStartRecording()`. That function runs `canStartRecording()`, the example's permission check, before it calls `StartRecording`. Permission is therefore tested again after either role change, and the recording begins only if the check passes.